**Letter to a new colleague who asked where `temperature` went**

Dear Tomas,

You upgraded the `anthropic` Python package to 2.0.0 and couldn't find `temperature`. Your install is fine. An Anthropic SDK sends the Claude API version that was current when its major version was released. Earlier SDK and CLI versions put `anthropic-version: 2023-06-01` on every request, while 2.0.0 sends `2026-10-21`. That version removed `temperature`, `top_p` and `top_k`, so the latest major SDKs dropped them from their types and the `ant` CLI dropped the flags.

Switching to cURL won't bring them back. On `2026-10-21`, a Messages or Message Batch request containing any of the three gets a 400 error, and `"temperature": 1.0` is refused too, although 1.0 is the default.

Whether output changes depends on what each call did before. With the parameters gone, sampling uses their defaults, just as a `2023-06-01` request did when it omitted them. Claude 4.7 and later models accept only those defaults already, so they sample as before. Your headline generator is different: it calls Claude Sonnet 4.6, which accepts other values, with a lowered `temperature` for steadier output. That effect disappears on `2026-10-21`, and no other setting restores it. Either drop the parameter and accept the default, or leave that request on `2023-06-01`.

You also asked about the cloud clients. The Amazon Bedrock and Google Cloud clients in the new SDKs send `2026-10-21` too. On Bedrock that version is available only for Claude 4.7 and later, so Bedrock calls to a model numbered 4.6 or lower stay on the SDK version they use today.

Regards,
Ines